Lindiwe, a customer success analyst, asks for a list of her recorded calls. The connection is up and the request goes through, but the server then reports that it failed partway, with little detail.

Her error is `Call handle error`, code `-32603`, from the Zoom MCP server. The troubleshooting guide in the partner-built Zoom plugin for Claude explains that the tool call was accepted at the protocol layer, but the server failed while handling it. One observed case was calling the `recordings_list` tool without its required arguments, which is worth checking first in Lindiwe's situation.

The fix is to re-check the required parameters against the live schema, the description of each tool's inputs that `tools/list` returns. She then retries the call with the missing arguments added.